A middle school science teacher needs three leveled worksheets for first period tomorrow, and he worries about opening a file in the morning to find it missing or nearly empty. He wants to know whether anything gets checked before the files reach him.

The `k12-lesson-differentiation` skill, part of Anthropic's `anthropics/k12-teacher-skills` repository, includes a check on its Word path, where every document is an editable Word file. After rendering, Claude is told to list `$OUTPUT_DIR`, the folder the documents were written to, and confirm that every document has both its `.docx` and its `.html`. If either one is missing or tiny, Claude is to rerun the script:

```bash
bash scripts/render_all.sh differentiation.json "$OUTPUT_DIR"
```

The check covers all four documents: the teacher plan and the worksheets for groups A, B and C.